Unfinished work in a `/math-proof:siege` run (math-proof plugin) is mined for ideas without being trusted. The judge planning a round reads the notes left by an interrupted engine and may turn them into a new query or an OPEN entry in the ledger of claims. Such notes alone cannot justify a PROVED entry, unless they contain a complete written proof or refutation of the goal. They belong to queries with status "partial" and are stored in the run directory as `DIR/round{r-1}_q{k}.partial.md`.